**Hi! My crawler tool has some early findings, but Claude's reply to my first "running" answer was blank, so I dropped it. What can I do with the findings?**

With Claude API async tools, your last `user` message still holds the call's first running result, the initial `tool_result` with `status: "running"`. Output doesn't belong in that block, so leave it alone. That gives you two choices.

The first is to keep waiting and include the early findings in the call's final result.

The second gets them to Claude sooner. Send the request again, let Claude respond, and then send the findings as a late result, meaning another `tool_result` block for the same call in a message after that response.